**Q: Single bookmark for Claude learning material plus the AI-readable docs?**

Bookmark the Claude Platform page called "Additional resources": https://platform.claude.com/docs/en/about-claude/additional-resources. It gathers two kinds of links in one place.

The first group is learning resources: Quickstarts, Courses, the Claude Cookbook, the use case guides and the Glossary. The second group covers documentation formats optimized for AI ingestion, meaning material prepared for a model to read. Two items appear there: the "API primer for Claude ingestion", a concise API guide meant for Claude, and llms.txt, a documentation index optimized for large language models. That one bookmark therefore covers both halves of your request.